**Reacting when a shared screen changes size or content**

If the resolution of a screen share changes, an app may need to resize the container that displays it. The Zoom Video SDK for Web supplies `{ width, height, type }` for that moment through the `share-content-dimension-change` event. A different situation, the sharer moving to another window or tab, is reported with only `{ userId }` through `share-content-change`. The Zoom plugin in the anthropics/knowledge-work-plugins repository documents the two events.

```javascript
client.on('share-content-dimension-change', (payload) => {
  console.log('Share dimension:', payload.width, 'x', payload.height);
  // Resize container if needed
});
```